Fast mode availability is defined per combination of model, platform and API. The feature, a faster inference configuration for Claude, exists only on select models. Each combination has its own status, either available or research preview, and its own beta header requirement. Claude Fable 5.2 on the Claude API illustrates this: fast mode is available through the Messages API but is not listed for Managed Agents. Check your exact combination before opting in.